It took Noor, a DevOps engineer, several rounds of feedback to get an outage write-up from Claude Cowork into the shape her team likes. She has started saving her corrections in a notes file so she can paste them in again next time.

Skills make the notes file unnecessary. A plugin skill in Claude Cowork, such as the Engineering plugin's `/incident-response`, is a starting point that can be customized with a team's own practices and expertise. Work already done can also be saved as a new skill. In the same task, Noor types:

```
Make what we've done in this task so far into a skill, or edit the /incident-response skill with my feedback.
```

After a few minutes of conversation, the skill runs with her standards from then on.